The prefixes `message_` and `content_block_` divide the six Claude API stream event types into two groups of three. The `message_` group describes the whole message: `message_start` holds metadata, `message_delta` holds `stop_reason` and usage, and `message_stop` marks completion. The `content_block_` group describes one block of content, such as text or a `tool_use` call: `content_block_start` begins it, `content_block_delta` adds to it, and `content_block_stop` completes it.